**Two builds, iOS and macOS, both set up with App Attest. A colleague insists Claude Fable is off limits for apps like ours. True?**

Your colleague is describing an older state of things. On January 5, 2027, Claude Platform opened Claude Opus 5.6 and the Claude Fable models to iOS and macOS apps that use App Attest, so from that date such apps could call them. Both of your builds fall within the change, since it named both Apple operating systems. One check applies before you pick a model: an organization that uses zero data retention should review the data retention requirements before choosing Claude Opus 5.6 (`claude-opus-5-6`) or Claude Fable 5.2 (`claude-fable-5-2`).